Multiagent orchestration and outcomes are two features of Claude Managed Agents that Anthropic announced as public betas on May 6, 2026. Anthropic presented them as two ways to take on bigger jobs through the API. Orchestration lets a lead agent delegate work to specialist agents, and outcomes has a separate grader hold the work to a rubric that the developer writes. Both features are available under the standard beta header:

```
managed-agents-2026-04-01
```